**Q: One of our Slack channels is about to be shared with another company. I figure Claude will just start answering there, and we'll have to re-attach our access bundles afterward. Right?**

A: Neither is the case. The Claude Code 2.1.300 changelog added Slack Connect support to Claude Tag, covering channels shared with another organization, but it is off by default. An Owner or a Claude Tag admin has to let Claude in Slack answer in those channels.

The bundles need no rework. Access bundles that an admin attached to a Slack channel keep applying once the channel becomes a Slack Connect channel, with no need to remove and re-attach them.